# Worked Example: Reading the Sample Schedule of Activities

The NIH/FDA clinical trial protocol template (`FDA-Clinical-Protocol-Template.md`, an asset of the `clinical-trial-protocol` skill in Anthropic's healthcare GitHub repository) supplies a sample Schedule of Activities in Section 1.3. It is an example that should be modified as appropriate.

The sample is a grid. Procedures are the rows, visits are the columns, and an X marks a procedure done at a visit. The columns start with Screening (Day -7 to -1) and Visit 1 on Day 1, and end with Visit 13 on Day 84 ±1 (Final).

Reading across the rows gives these patterns:

- Informed consent, demographics, medical history, pregnancy test and EKG (as indicated) are marked at screening only.
- Randomization is marked at Visit 1.
- The study intervention is administered at Visits 1, 4, 7 and 10.
- Physical exam and vital signs fall at screening and Visits 1, 4, 7, 10 and 13.
- Concomitant medication review, hematology, serum chemistry, adverse event review, other assessments (e.g., immunology assays, pharmacokinetic) and Case Report Form (CRF) completion are marked in every column.
- Performance status and radiologic/imaging assessment have rows as well.

Two footnotes add detail. Footnote a defines serum chemistry as albumin, alkaline phosphatase, total bilirubin, bicarbonate, BUN, calcium, chloride, creatinine, glucose, LDH, phosphorus, potassium, total protein, AST, ALT and sodium. Footnote b specifies a serum pregnancy test for women of childbearing potential.

The ±1 on Visits 2 through 13 is an allowable window, which the template wants stated for all visits. Real windows depend on feasibility and on the relevance of the time point to study endpoints: pharmacokinetic studies may tolerate little or no variation, timed in minutes or hours, whereas several weeks might be allowed around a 6-month follow-up visit.